**Finding out who belongs to an organization in the Claude API**

Looking up one particular member of an organization takes that person's user ID, placed at the end of the users path. Seeing the membership as a list takes the same path with no ID attached. The Claude API beta reference gives each case its own name.

One member, through Get User:

```
GET /v1/organizations/users/{user_id}
```

The organization's members, through List Users:

```
GET /v1/organizations/users
```